Anthropic's IAM roles on a customer-owned Amazon S3 bucket in Enterprise Frontier Safeguards (EFS, beta) have no ability to change three bucket settings: the bucket policy, versioning, and the lifecycle rules. Those settings are what protect object versions under `slab/`, since versioning and the policy's `NobodyHardDeletesSlabVersions` statement leave permanent deletion there to the lifecycle rules alone.